State management for a long-running Claude agent works best with three kinds of storage, each matched to a kind of information. JSON or another structured format holds data such as test results and task status, and it makes schema requirements explicit to Claude. Unstructured text holds general progress notes and context. Git holds a log of what has been done, along with checkpoints that can be restored. This split applies to current Claude models, including Claude 4.6 and later models and Claude Haiku 4.5.